**I always set the `anthropic-version` header on Claude calls. Do I do the same when counting tokens on Google Cloud's Google managed route?**

On that route the version moves into the JSON body. The example request for Claude's Token Count API on Google Cloud (Google managed) sends no `anthropic-version` header and carries a body field spelled with an underscore:

```json
{
  "anthropic_version": "2026-10-21",
  "model": "claude-opus-5-5",
  "messages": [{"role": "user", "content": "Hello, world"}]
}
```

Your habit fits two other routes. The token-counting examples for Google Cloud (Anthropic managed) and Microsoft Foundry both send the header `anthropic-version: 2026-10-21`, spelled with a hyphen. The date is the same in all three cases, and what differs is the location (body or header) and the spelling (`anthropic_version` or `anthropic-version`).